**Decision guide: what to build next for a Claude support chatbot**

*Does the chatbot need to act, or to fetch information during a chat?* Fixed facts such as business hours can live in the prompt as static content. A task such as quoting an insurance premium depends on details that the customer provides, and it calls for Claude's client-side tool use, which supports actions and dynamic retrieval. Before writing code, list the outside tools or APIs that the prompt should rely on. Anthropic's customer support guide starts with just one, a quote calculator named `get_quote`.

*Where does the work of the tool go?* It goes in your application. The definition that you send to Claude is a signaling device: Claude uses it to indicate that a tool should be used and to specify the arguments. Your own function, `get_quote` in the insurance case, then produces the result.

*How do you learn whether the prompt is good enough?* Deploy it somewhere resembling production and run evaluations, because its performance is difficult to know otherwise. A small application is sufficient. The guide combines the prompt with the Anthropic SDK and puts a Streamlit interface, a Python framework, in front.

*How should the SDK code be organized?* Put it in a `ChatBot` class, in `chatbot.py` for Python or the equivalent module in another language. One main method, `generate_message`, calls the API, and the other, `process_user_input`, takes each customer message. In Python the setup is short:

```python
from anthropic import Anthropic
from dotenv import load_dotenv

load_dotenv()


class ChatBot:
    def __init__(self, session_state):
        self.anthropic = Anthropic()
        self.session_state = session_state
```

The client is created once the environment has been loaded, and the conversation accumulates in `session_state.messages`.